**`application/vnd.amazon.eventstream` on a Claude Code gateway**

`application/vnd.amazon.eventstream` is the binary body type that Amazon Bedrock returns from `/model/{model}/invoke-with-response-stream`. On the Amazon Bedrock InvokeModel format, Claude Code reads the streaming response as exactly that binary body. Two gateway changes make it unparseable for Claude Code: converting the body to server-sent events, and rewriting the `Content-Type` header. An LLM gateway exposing this format should relay both the body and that header as Bedrock returned them.